"Crazy", "blind spot" and "lame" are the three terms given as examples of ableist language that marketing copy should avoid. The list appears under the heading "Inclusive Language", within the terminology management guidance of a skill that reviews drafts against brand guidelines. That skill is brand-review, from the marketing plugin in Anthropic's knowledge-work-plugins repository.